**Staying compatible while the Claude API grows**

An SDK is compiled into an application on one date and keeps calling an API that changes afterward. The Anthropic Java SDK answers this problem in its type design and in its release policy.

Consider a response field with a fixed set of values. If that field were a plain Java `enum` and the Claude API later began responding with a new value, the application could hit a runtime exception. Plain enums are not trivially forward compatible, so the SDK models such types as open, enum-like classes. `Model` and `AnthropicBeta` are two examples. Each offers an `of(String)` factory that takes any string, which also lets a request name a model or beta header that came out after the installed SDK version:

```java
import com.anthropic.models.beta.AnthropicBeta;
import com.anthropic.models.messages.Model;

Model model = Model.of("some-new-model");
AnthropicBeta beta = AnthropicBeta.of("some-new-beta-2026-01-01");
```

New fields raise a similar concern. Adding a field to a data class is not a backwards-compatible change, so an SDK built from data classes would break its users each time a class gained one. The Anthropic Java SDK leaves data classes out for that reason.

The release policy covers what type design cannot. The package generally follows SemVer (semantic versioning), with two exceptions in which a minor version may carry a backward-incompatible change. One concerns library internals that are technically public but were not intended or documented for outside use. The other concerns changes that are not expected to affect the vast majority of users in practice. Code that depends on such internals can therefore break on a minor upgrade.